Defining the problems worth solving falls to human expertise, and the tactical work of implementation falls to AI, in the model toward which Anthropic sees software development evolving. Anthropic frames this as what the patterns emerging in 2026 suggest. The statement comes near the end of the foreword to its 2026 Agentic Coding Trends Report.